**We have a Google Cloud service account. How do Claude Tag sessions use it, and can they act as one of our Workspace users?**

Add a Bundle credential of type `gcp_service_account_key` with the Claude API's beta Create Bundle Credential endpoint. Claude Tag uses the key to obtain an access token and sends that token with the session's requests.

```json
{
  "auth": {
    "type": "gcp_service_account_key",
    "key": "<service account JSON key file>",
    "scope": "<scope-1> <scope-2>",
    "subject": "user@example.com"
  }
}
```

`key` is a string holding the service account's JSON key file, and it is never returned. `scope` takes one or more OAuth scopes with spaces between them. `subject` is optional: give a Google Workspace user's email address to act as that user, or null to act as the service account.